**Which web search class for Claude in Java?**

*I've always used `WebSearchTool20250305`, and now autocomplete also offers `WebSearchTool20260318`. Should I switch everywhere? Some of our traffic runs on Vertex.*

Switch only where the model and platform fit. In the Claude API Java SDK, `WebSearchTool20260318` is the web search variant with dynamic filtering. It is for Claude 4.6 and later models, with Fable and Mythos included, and you import it from `com.anthropic.models.messages`.

Keep `WebSearchTool20250305` in three cases: models older than Claude 4.6, Vertex, and Foundry deployments hosted on Azure. Your Vertex traffic therefore stays on the class you already use.

Web search is non-beta, so the requests go through `client.messages()`.